A restaurant owner is trying to picture daily life a few years out. Will one AI helper run his meals, his doctor's appointments, his bank accounts and his business, or will he use several?

Aaron Dignan, VP of Product & AI at Rocket Money, gave his company's answer in a Q&A with Anthropic. Rocket Money's hypothesis is that people will eventually hire a handful of specialized agents for the major roles in their life and will not have one agent for everything. Dignan reasoned by analogy to wealth: "Even a billionaire wouldn't hire one person to handle their food, their health, their money, and their business." He tied this to quality, saying specialization keeps each agent focused and high quality. Rowan, Rocket Money's financial assistant built on Claude, is intended to stay focused on money. Dignan presented the idea as a hypothesis.